**I'm handling browser tool calls from Claude's beta Messages API, and I see `scroll` calls with no amount given. My understanding is that the default is three wheel notches. Is that right?**

Yes. In the `scroll` action of the `browser` toolset, `scroll_amount` is optional and defaults to 3. Its unit is scroll-wheel notches rather than pixels, and the accepted range runs from a minimum of 1 to a maximum of 10. A call that omits the field scrolls three notches in the chosen `scroll_direction`, while the largest single scroll looks like this:

```json
{
  "scroll_direction": "down",
  "target": { "type": "coordinate", "x": 640, "y": 400 },
  "scroll_amount": 10
}
```